An Agent Skill's `SKILL.md` frontmatter can hold more than `name` and `description`, and an MCP server may want to surface those extra fields on the resource itself. Doing so is optional. A server that opts in places the fields in the resource's `_meta` object, and the keys it uses there should carry the reverse-domain prefix `io.modelcontextprotocol.skills/`. Both the permission (MAY) and the prefix recommendation (SHOULD) are set out in SEP-2640, the Model Context Protocol Skills Extension, created 2026-04-23.